BlueFlame used Claude's vision capabilities to process financial documents rich with charts and graphs for lean investment teams, according to Anthropic's article "Building AI agents for startups" (November 3, 2025). Document analysis time fell from 4+ hours to minutes. Anthropic also reported that the platform supported an average of 30 client queries daily and automated the simultaneous comparison of hundreds of companies.